`settings` on an `anthropic_beta_claude_tag_slack_channel` resource is where Terraform switches Claude off in a Slack channel. Keep the resource, set `enabled = false`, and apply:

```hcl
resource "anthropic_beta_claude_tag_slack_channel" "incidents" {
  slack = {
    workspace_id = "T01ABCD2EFG"
    channel_id   = "C0123456789"
  }

  settings = {
    enabled = false
  }
}
```

Leave your other settings in the block, since Terraform clears any you omit except the reply mode. Destroying the resource doesn't do the same job: once removed from Claude Tag, a channel inherits whether Claude is on, so Claude can return. The Claude Tag API is a beta for Claude Enterprise organizations only.